With `gcp_base_url` in its manifest, the Claude Office add-in keeps the Vertex AI request format and changes only the destination. Requests no longer go to `https://<region>-aiplatform.googleapis.com/v1/...`. They go to the organization's gateway:

```
<gcp_base_url>/projects/<project>/locations/<region>/publishers/anthropic/models/<model>:rawPredict
```

Streaming responses use the suffix `:streamRawPredict` in place of `:rawPredict`. Authentication does not move to the gateway. Each user continues to sign in with Google, and both sign-in and token refresh go to `accounts.google.com` and `oauth2.googleapis.com`.